**My app trims old tool results out of the conversation. Now Claude tries to edit a file it read earlier and hits `File has not been read yet`. Is there a fix?**

The TypeScript Agent SDK has a `Query` method for this: `seedReadState(path, mtime)`. It marks a file as already read so that a later Edit doesn't fail with that error. It is meant for the case where your application dropped an earlier `Read` result from the conversation context and Claude will edit that file next.

```typescript
const q = query({ prompt: messageStream });

// stat was captured at the time of the earlier read
await q.seedReadState("src/app.ts", Math.floor(stat.mtimeMs));
```

The `mtime` argument is the file's modification time at that earlier read. If the file changed afterward, Claude Code skips the mark. The method requires TypeScript SDK v0.2.83 or later.